**Who the Claude gift purchase restriction affects**

Claude gift subscriptions, which let a buyer give a Claude plan to another person, are currently unavailable for purchase on every account. No account is singled out by the restriction. A user who tries to buy a gift and cannot do so has nothing to repair on their side, because the same situation applies to all Claude users alike.